Video editors at a small studio keep mistyping folder paths when they set up an in-house tool for searching footage. The studio's technical lead would like them to click a folder instead of typing its location.

The tool is an MCPB bundle, a local MCP server packaged with its runtime, and its install-time settings are defined in the manifest's `user_config` block. The `directory` and `file` types render native OS pickers. The manifest reference in the `build-mcpb` skill, from the `mcp-server-dev` plugin, recommends them over free-text paths for better UX and validation. She changes the field's type from `"string"` to `"directory"`:

```json
"rootDir": {
  "type": "directory",
  "title": "Root directory",
  "description": "Directory to expose to the server.",
  "default": "${HOME}/Documents"
}
```

For a setting that names a single file, she would use `"file"`.